**Q: I want to close my own Claude Console account, but my teammates should keep theirs. If I delete it from settings, is it just me that goes?**

No, the delete option in Claude Console settings reaches further than your own login. Deleting a Claude Console account means deleting the Console organization, which is the shared account that you and your teammates belong to. A Console Admin carries out the deletion from Console settings, and it affects all members of that organization, not only the Admin who clicks the button. Since you want your teammates to carry on as they are, don't use that option. If the whole organization really should go, notify everyone first and back up what you need, because the deletion can't be reversed after seven days.